**Q: I'm new to this. Our organization has an RBAC group already. How do I check who's in it and put someone else in, using Python?**

Membership lives in a nested beta resource of the Anthropic Python SDK, `client.beta.organization.rbac_groups.members`. RBAC stands for role-based access control. To see the members, call `members.list(rbac_group_id, **params)`, which makes a GET request and returns `SyncPageCursor[BetaRBACGroupMember]`. To add one, call `members.add(rbac_group_id, **params)`, which makes a POST request and returns a single `BetaRBACGroupMember`. Both take the group's ID as their first argument and both use the path /v1/organizations/rbac_groups/{rbac_group_id}/members. Note that the method is named `add`, not `create`.

```python
members = client.beta.organization.rbac_groups.members
current = members.list(rbac_group_id)
added = members.add(rbac_group_id, **params)
```